The Claude API identifier for Claude Sonnet 5.6, `claude-sonnet-5-6`, is fixed. It carries no date suffix, unlike the older `claude-sonnet-4-20250514`, and no separate alias exists for it. A Messages API request in the Python SDK passes the string exactly as written:

```python
client = anthropic.Anthropic()

response = client.messages.create(
    model="claude-sonnet-5-6",
    max_tokens=4096,
    messages=[{"role": "user", "content": "Summarize the benefits of unit testing"}],
)
```